**Changing the watched files when Claude Code enters another directory**

After Claude runs `cd` into a different folder, the files worth monitoring can be different too. Claude Code lets the hook that fires on the move hand back a fresh list of absolute paths, which overwrites the dynamic list used by `FileChanged`, the event for watched files changing on disk. Sending no paths at all empties that list, a common step on arrival in a new directory. Files named in a `matcher` are unaffected and always remain under watch. The mechanism is the `watchPaths` array in `CwdChanged` output:

```json
{
  "watchPaths": ["/Users/my-project/.envrc"]
}
```